# Comparison: how much of a file a Claude Code mask replaces

In Claude Code's `sandbox.credentials.files` setting, an entry with `"mode": "mask"` gives sandboxed commands on Linux and WSL2 a copy of the file with secrets replaced. Optional fields decide how much is replaced. On macOS the file is unreadable inside the sandbox instead.

| Fields on the entry | What is replaced |
| :- | :- |
| Neither `extract` nor `decode` | The entire content, by one sentinel (placeholder) |
| `extract` | The text in capture group 1 of each match |
| `"decode": "jwt"` | Each verified JSON Web Token (JWT) found by a built-in pattern |
| `extract` and `decode` | Captures that verify as JWTs |
| `decode` and `maskClaims` | The named top-level payload claims in each verified JWT |

`extract` is a regular expression string and needs at least one capturing group. It fits files whose remaining content has to stay parseable.

`decode` substitutes a structurally valid fake token, so code that decodes the JWT keeps working. If no candidate verifies, the `onExtractNoMatch` field decides the result, and its default `"warn"` leaves the real file readable.

`maskClaims` is the finest option. It takes an array with at least one claim name, cannot be used without `decode`, and rebuilds the token so that the other claims remain readable. A list that matches no claim also falls to `onExtractNoMatch`.

`maskDuplicates` widens the result. When `true`, it replaces verbatim copies of each masked value found elsewhere in the file, for instance in a comment. It is `false` by default and has an effect only alongside `extract` or `decode`. Because it compares raw substrings, reserve it for long, high-entropy secrets.